Users of a wine cellar app paste in label text, and Claude Sonnet 5.6 fills a record through structured outputs. Some bottles show no year, yet saved records sometimes have one. The developer added "return null if there's no vintage" to the prompt, and the problem remained.

The cause is the schema, which requires a number. When a schema demands a value that the input text lacks, Claude Sonnet 5.6 can make one up or fail to match the schema. Asking for `null` in the prompt isn't enough, because the schema itself has to permit it. One way is an `anyOf` with a null branch:

```json
"vintage": {
  "anyOf": [{ "type": "integer" }, { "type": "null" }]
}
```

The same advice holds for strict tool use: any tool input that might be missing from the text should allow `null` in its schema.